Claude auto-connect, which connects members to supported apps on first use without a sign-in screen, involves a narrow check on Claude's side. Claude checks organization membership only. It does not check single sign-on (SSO), it does not check multi-factor authentication (MFA), and it does not check the sign-in rules that belong to the connector itself.